**Q: My company is on the Claude Team plan and we use a plugin that comes with a connector. Who sets that up, me or an admin? And do we all share one login?**

Both of you have a part, and the login isn't shared. On Team and Enterprise plans, an Owner adds the plugin's bundled MCP connector for the organization. Members then connect to it with their own account.

The connector is the remote MCP server that the plugin references in its `.mcp.json` file. On claude.ai and in Cowork, it's listed under **Connectors** on the plugin's page, and sign-in goes through the server's OAuth flow. If an Owner hasn't added it yet, ask one to do so, then connect yourself.